# Bringing MCP Resources in line with filesystem semantics

Making MCP Resources line up with general filesystem semantics is the job of a dedicated Model Context Protocol (MCP) working group. Anyone interested in that alignment can look for `#filesystems-wg` on Discord, the channel of a group led jointly by Sambhav Kothari, Ola Hungerford, and Daniel Temesgen. The group goes by the name Filesystems.